Single commands are no longer the problem for the developer behind a campsite-reservation assistant: flags, request bodies and output formats all make sense. Two bigger jobs remain. The agent definitions should live in the team's repository, and a server with no display has to run commands against two workspaces.

Claude Platform documents these `ant` CLI topics in two separate guides. "CLI scripting and automation" covers version control for API resources, scripting patterns, and use from Claude Code, so the repository job starts there. "CLI authentication options" covers API keys, headless hosts, multiple workspaces, and named profiles, which matches the server job. A named profile is selected for one command with the global `--profile` flag. With the latest version of `ant`, that flag takes precedence over `ANTHROPIC_API_KEY` and `ANTHROPIC_AUTH_TOKEN`.